The exit code of `recalc.py`, the recalculation script in Anthropic's xlsx skill (anthropics/skills repository), does not indicate whether a workbook is free of errors. It exits non-zero in only one case: when its JSON has an `error` key in place of `status`, meaning nothing was recalculated. A result of `errors_found` exits 0. The skill accordingly warns Claude never to treat a clean exit as a clean workbook.